Timeouts are not measured by the Claude Messages API for async tools, the feature that lets an application answer a slow call as running and send the result later. When Claude has ended its turn and calls are still open, the application sets its own limit on how long to wait. The limit should be longer than the slowest tool takes. Once it passes, the application ends the running calls early with a `failed` result, and it stops the work itself in its own code.